**Can my self-hosted Claude Managed Agents server still hand execution off to a cloud environment?** *I'd like to host the server but skip running any compute for the agents.*

No. Cloud environments belong to the hosted service, and your server answers an attempt to create one with a `400` error. The replacement is an environment of type `self_hosted`, with workers that you deploy for it.

You may already own part of this. Teams that run self-hosted sandboxes with the hosted service can keep those workers, though they need reconfiguring to point at your server. Whichever workers you use, keep one polling each environment, because a session stalls at the first call that needs a worker if none is there.